**Closing the books on December 2026 by cost code**

Month-end chargeback needs December's spend for each `cost_code`, counting projects as well as tagged chats and sessions. In Python, with `ANTHROPIC_API_KEY` set to an Analytics API key, the range runs from December 1 to January 1 and the tag value is read from the nested `claude_apps` entry. Each amount is in cents. The method is the Usage and Cost Analytics API's `client.beta.organization.analytics.cost.list`; this report is in beta for eligible Claude Enterprise organizations.

```python
import anthropic

client = anthropic.Anthropic()

december = client.beta.organization.analytics.cost.list(
    starting_at="2026-12-01T00:00:00Z",
    ending_at="2027-01-01T00:00:00Z",
    group_by=["tags.claude_apps[cost_code]"],
    limit=1000,
)

for row in december:
    tags = row.group.tags or {}
    code = tags.get("claude_apps", {}).get("cost_code")
    print(f"{code}: {row.cost.amount} cents")
```